Someone else could sign in as a user when an app picks up the sign-in's result from the developer's back end, for instance by polling. The danger concerns apps that wait for a login to finish, whether they are mobile apps, desktop apps or command-line (CLI) tools. Developers building these with Sign in with Claude, which is in beta, must keep the app from obtaining the result that way.